**Q: In Claude Code's Bash sandbox, an AWS STS `GetCallerIdentity` call works, but my other STS and IAM calls get refused by the proxy. Why, and can I allow them?**

For AWS STS and IAM, the sandbox signs only `GetCallerIdentity`. Other calls can return credentials that the sandbox cannot mask, so the sandbox network proxy refuses them with this reason:

```
For AWS STS and IAM the sandbox signs only GetCallerIdentity, because other calls can return credentials it cannot mask
```

To allow them, add the STS or IAM host named in the message to the `injectHosts` list on the access key ID's `sandbox.credentials.envVars` entry. That list replaces the default of every allowed host, so also include other hosts the key needs, such as `*.amazonaws.com`. If managed settings mask the access key ID, an admin must add the host.